**Four claims about eval hill-climbing, checked**

Eval hill-climbing, as in `/claude-api hillclimb`, tunes a Claude-powered app by alternating changes with runs of a fixed eval. These four statements sound reasonable, and each needs a correction.

**"Every round must contain exactly one change."** That is the normal rule, and it has an intentional exception. A breadth pass adds minimal content for many uncovered dimensions in a single round. The dimensions are independent, the goal is coverage instead of attribution, and none of them alone would shift the score enough to measure. In that situation one combined round gets further than ten serial ones.

**"The eval passed its trust check, so the grader is settled."** The check run before the loop establishes trustworthiness at that moment. It does not rule out a grading fault in one feature turning up many rounds later.

**"The final number is always a test-split delta."** Usually it is: the test score of the winning version against the baseline. A run with no split has no test set, so it reports the whole-set delta with the label **directional**. A run that chose the optional three-way split keeps a test slice in reserve until the loop ends, then scores only the baseline and the winner on it.

**"The written report should contain everything, so nobody needs `report.html`."** The closing text report is short, and it accompanies `report.html` without replacing it. For per-case detail, and for transcripts (full viewer) or trace files (lite), it points to `report.html` and does not paste the material inline. It is written in parallel with the final `narrative.md` and `report.html`. Its home is the PR description when the user wants a pull request, and a markdown file when they do not.